A backend developer at an e-commerce company is building a prototype on the Claude API and wants to check how much of the team's monthly allowance exists and when it lapses. He has been searching the company's Team plan invoices, and his manager fears that the prototype's calls will inflate the subscription bill.

The allowance is the Claude Team plan's monthly API credits, and the place to see them is the Claude Console. In the Console organization linked to the plan, all credits appear under Settings > Billing, each with its amount and expiry date. This is a different screen from Organization settings > Billing, where owners manage the Team plan's payment method.

The manager's worry has a direct answer: this API usage is never charged to the Claude plan. The developer can check the expiry date in the Console when scheduling his tests.